Some Claude models respond straight away, with no reasoning, until the request asks for it. To let such a model determine for itself when and how long to think, add one parameter to the Claude API request. It doesn't need removing when the code later targets a model that already thinks by default, because the request works there too. The parameter is `thinking`, and the value `{"type": "adaptive"}` switches on adaptive thinking.